A developer on an internal-tools team has a "Weekly compliance scan" agent and a Python script that someone runs on Friday evenings. He wants to run setup code once and have the scan repeat by itself.

A scheduled deployment in Claude Managed Agents does this, creating a session autonomously on each cron firing. The Python SDK call is:

```python
deployment = client.beta.deployments.create(
    name="Weekly compliance scan",
    agent=agent.id,
    environment_id=environment.id,
    async_tools={"type": "enabled"},
    initial_events=[
        {
            "type": "user.message",
            "content": [{"type": "text", "text": "Run the weekly compliance scan."}],
        },
    ],
    schedule={
        "type": "cron",
        "expression": "0 20 * * 5",
        "timezone": "America/New_York",
    },
)
```

Here `agent` and `environment` are objects he already has, and their IDs fill the two required fields. The `initial_events` list kicks off each run, and the schedule means Fridays at 8 PM New York time. The SDK sets the required `managed-agents-2026-04-01` beta header automatically.